**`betafallback.BetaRefusalFallbackMiddleware()` cleans handover markers from outgoing history**

`betafallback.BetaRefusalFallbackMiddleware()` is the Go SDK's client-side refusal fallback middleware, a beta feature that retries refused Claude requests on the models you list. Responses that changed models contain `fallback` blocks, which mark each handover. Like its Python, TypeScript, C#, Java, PHP, and Ruby counterparts, it takes those blocks out of the history before a request is sent, so application code can store responses unchanged. A client that lacks the middleware passes the blocks along as they are, and the API then needs a `server-side-fallback` beta.